Look at how your own prompt is written if the answers keep arriving full of Markdown. A prompt's formatting might carry over into what current Claude models produce, Claude 4.6 and later and Claude Haiku 4.5 among them. Rewriting a Markdown-heavy prompt without the Markdown can lower the amount of it in the output. The general technique is matching the style of the prompt to the style of the output you want.